**Does Claude Tag have anything like firewall rules that I can manage from code? We're on Claude Enterprise.**

Domain entries are the closest fit. A domain entry belongs to a Claude Tag Bundle and works at the host level: it names one or more hosts and either allows or blocks Claude's network requests to them. Adding entries to a Bundle is how you control which services Claude can reach.

You can manage the entries through the Claude Tag API. That API is in beta, under the beta header `experimental-claude-tag-2026-10-21`, and it is available to Claude Enterprise organizations only, so your organization meets that condition. Typical jobs are opening access to a service that needs no credential, stopping requests to a host, and auditing what a Bundle allows or blocks.